Grepping a saved report for an error sentence seen on screen minutes earlier, the maintainer of a poetry-workshop app on Claude Fable 5.2 finds no match and suspects a broken log.

The difference is deliberate. `drop_block_probe.py`, which replays requests to test preserved thinking (the Claude API check that replayed `thinking` blocks match their original conversation), sanitizes errors in its `--json` output in two ways:

- A 400 from the conversation check is stored as a reconstruction of its fixed form: block path, fixed clause and first-changed-message diagnostic. The server's own line is never stored.
- Every other error is reduced to its type and field path, because API validation messages can echo request values.

The full error text still prints on the terminal, so the maintainer reads the exact wording there during the run.